Two test runs that were supposed to differ came back looking suspiciously alike. Dmitri, a backend contractor, had turned Claude Code down for a quick chore on Monday, then opened a new session on Tuesday assuming it would start from standard behavior.

One likely cause is persistence of the effort level, the Claude Code setting for how many resources the model spends on a prompt. Once set with `/effort`, the levels low through xhigh stay in force in the next session. Max is the exception: it is session-only unless set through the `CLAUDE_CODE_EFFORT_LEVEL` environment variable.

For a fair comparison, Dmitri makes each run declare its own level instead of inheriting one. He passes the flag at launch, as in `claude --effort low` or `claude --effort max`, and for the default run he starts `claude` and types `/effort auto`.